**How `allowed_inference_geos` checks an agent's pin**

`allowed_inference_geos` is the workspace's allowlist of inference geographies. In Claude Managed Agents, an `inference_geo` pin (the field in the `model` object that fixes where model requests are served) is validated against it at three stages: when the agent is saved, when a session is created from the agent, and on every turn the session serves.